A talent acquisition manager at a retail chain would like to describe what she needs in ordinary sentences instead of configuring each step by hand. Fountain Copilot, part of the frontline workforce management platform Fountain, is built for that, according to Anthropic's case study. Copilot serves as the orchestration agent: users set up, operate, optimize and support their frontline operations through natural language, while Claude coordinates actions across specialized agents. For the pile of applications on her desk, the study describes a second role. Claude also powers Fountain's automated candidate screening, which does three things: it reviews applications, matches criteria, and routes candidates based on fit. The study reports that Fountain achieved a 50% reduction in manual screening effort with Claude.